**Pairing transcript: Priya and Tom connect a user's Slack to Claude Managed Agents (Ruby SDK)**

*Tom:* Our agent lists Slack's MCP server in `mcp_servers`. Do I paste Alice's token into the agent too?

*Priya:* No. In Claude Managed Agents, which the Ruby gem exposes under `client.beta`, the agent declares the server without auth. Credentials live in a vault, a container that a session attaches by ID. Start by making one for Alice.

```ruby
vault = client.beta.vaults.create(
  display_name: "Alice",
  metadata: {external_user_id: "usr_abc123"}
)
puts vault.id # "vlt_01ABC..."
```

*Tom:* So this vault stands for a single person.

*Priya:* Here, yes. It carries her name as a label and our user ID in `metadata`, and her Slack OAuth credential goes inside it. That's step two, and the vault ID is the first argument.

```ruby
credential = client.beta.vaults.credentials.create(
  vault.id,
  display_name: "Alice's Slack",
  auth: slack_auth # the mcp_oauth hash we build from her tokens
)
```

*Tom:* We already gave a `display_name`. Why a second one?

*Priya:* They label different objects. `"Alice"` names the vault, and `"Alice's Slack"` names one credential within it.

*Tom:* And step three?

*Priya:* Hand the vault to the session. The agent and environment must exist already.

```ruby
session = client.beta.sessions.create(
  agent: {type: "agent", id: agent.id, version: agent.version},
  environment_id: environment.id,
  async_tools: {type: "enabled"},
  vault_ids: [vault.id]
)
```

*Tom:* Vault first, credential second, session last. Note to self: `vault_ids` is an array. What if we later want to archive her vault?

*Priya:* One line, with the ID passed positionally: `client.beta.vaults.archive(vault.id)`.